**Q: What is Advolve, and where does Claude fit into its product?**

Advolve is a small, AI-native company that Anthropic's case study describes as a B2B Service-as-a-Software business. It works in digital marketing, and its product automates the entire process of acquiring customers digitally. Claude, which Advolve accesses through the Claude Platform, is the central orchestrator of Advolve's AI platform. The case study says this setup lets companies achieve human-level performance in managing multi-million dollar advertising budgets. Anthropic lists Advolve under the professional services industry and gives its location as North America.